Setting `artifactsDesignSystemsEnabled` to `false` in Claude Desktop on third-party (3P) has two effects on conversations. Users can't pick a design system (brand and style templates for Design and Slides) for a conversation, and Claude applies no default, neither the organization's nor the one that the user chose. A conversation that already uses a design system is the exception and keeps it. The key works in Claude Desktop 19.9903.0 or later.